A developer connecting a service to Claude may want to offer actions Claude can take, data Claude can access, or ready-made interactions for particular tasks. The Model Context Protocol (MCP) has a form for each. Actions are exposed as tools, data as resources, and predefined interactions as prompts. Together, tools, resources, and prompts are how an MCP server presents its capabilities to Claude.